Core Maintainers and Lead Maintainers of the Model Context Protocol (MCP) are responsible for all aspects of the project. Their scope includes documentation, issues, suggestions for content, and every other part under the MCP project at https://github.com/modelcontextprotocol. Maintainers, who drive individual components such as SDKs, documentation and Working Groups, have a narrower duty: documentation, issues and content suggestions for their own area. They are still encouraged to take part in general maintenance of the MCP projects.